`served_version_id`, compared with the `id` in a create-version response, tells you whether members are getting your new upload. In the Claude Enterprise Plugins API, you read the plugin after uploading, and equal values mean that the version is served. This Anthropic Python SDK example assumes that `version` holds the object returned by the upload:

```python
plugin = client.organization.plugins.retrieve("plugin_01Hq3vX8kZcN2mB7pR4tY9wL")
is_served = plugin.served_version_id == version.id
```